In a greenhouse-planning tool, Claude Opus 4.7 drafts planting schedules and asks another model for a second opinion. The developer copies that opinion into a debug panel as readable text, and now wants the main model to be Claude Opus 5.6.

That second opinion comes from the advisor tool, and the model consulted is the advisor. When Messages API code moves to Claude Opus 5.6 from Claude Opus 4.8, 4.7, 4.6, or Claude Sonnet 5, it must use a supported advisor and expect the advice to be encrypted, so the debug panel needs rethinking.

Projects leaving Claude Sonnet 5.5 or Claude Sonnet 5.6 have a different step: replace any Sonnet model named as an advisor or as a fallback, the model that retries a refused request. The permitted fallbacks for Claude Opus 5.6 are `claude-opus-5-5`, `claude-opus-5`, and `claude-opus-4-8`.